Readable guidance isn't available for every model pairing in the Claude Messages API advisor tool, which is in beta. The model that performs the task and requests guidance is the executor, and certain executors work only with advisor models that encrypt their advice. With one of those, the application can't see the plan. Otherwise, pick an advisor from the plaintext group, such as `claude-opus-4-8`, after confirming that the pair is valid. Check the executor's accepted advisors first, then look for a plaintext advisor among them.